After some time dragging points on an interactive scatter, a learner may want to check whether their intuition is now reliable. One way is to commit to a guess about what an outlier will do to the line before moving it, and then hear whether the guess held. Claude on Claude.ai can run this by generating test scatters and judging each guess. The user gets it by asking Claude to turn the canvas into a prediction test.